**How to pin a model in Claude Code and label it in the `/model` picker**

This procedure pins the `sonnet` alias to a model ID of your choice and controls how that model appears in the picker that the in-session `/model` command opens.

1. Set `ANTHROPIC_DEFAULT_SONNET_MODEL` to the model ID that `sonnet` should resolve to.
2. Give the row a display name with `ANTHROPIC_DEFAULT_SONNET_MODEL_NAME`. If you skip this step, the row shows the model's name when Claude Code recognizes the pinned ID, and the pinned ID itself otherwise.
3. Add a display description with `ANTHROPIC_DEFAULT_SONNET_MODEL_DESCRIPTION`. Without it, the row carries a default description that begins `Custom Sonnet model`.
4. List what the pinned model supports in `ANTHROPIC_DEFAULT_SONNET_MODEL_SUPPORTED_CAPABILITIES`, as comma-separated capabilities such as `effort,thinking`.

On macOS, Linux or WSL, with your own ID in place of the placeholder:

```bash
export ANTHROPIC_DEFAULT_SONNET_MODEL="<your-sonnet-model-id>"
export ANTHROPIC_DEFAULT_SONNET_MODEL_NAME="Team Sonnet"
export ANTHROPIC_DEFAULT_SONNET_MODEL_DESCRIPTION="Pinned for the backend team"
export ANTHROPIC_DEFAULT_SONNET_MODEL_SUPPORTED_CAPABILITIES="effort,thinking"
claude
```

The `opus` and `haiku` aliases follow the same pattern. Pin them with `ANTHROPIC_DEFAULT_OPUS_MODEL` and `ANTHROPIC_DEFAULT_HAIKU_MODEL`. Name their rows with `ANTHROPIC_DEFAULT_OPUS_MODEL_NAME` and `ANTHROPIC_DEFAULT_HAIKU_MODEL_NAME`, which have the same fallback as the Sonnet variable. Describe them with `ANTHROPIC_DEFAULT_OPUS_MODEL_DESCRIPTION` and `ANTHROPIC_DEFAULT_HAIKU_MODEL_DESCRIPTION`, whose defaults begin `Custom Opus model` and `Custom Haiku model`.

Capability lists for those two go in `ANTHROPIC_DEFAULT_OPUS_MODEL_SUPPORTED_CAPABILITIES` and `ANTHROPIC_DEFAULT_HAIKU_MODEL_SUPPORTED_CAPABILITIES`. A pinned Fable model takes its list from `ANTHROPIC_DEFAULT_FABLE_MODEL_SUPPORTED_CAPABILITIES`.

To keep the values for every session, add the `export` lines to `~/.bashrc`, `~/.zshrc` or your shell's profile file.